An operations lead at a small wealth firm knows their portfolio software produces reports but never hands back a list of holdings. He wants to know what a private-investments review built on it will be missing.

For this case, the `alts-brief` skill in Anthropic's Claude for Financial Advisors plugin follows a shared rule file, `partials/rules/report-only-systems.md`. In the alts brief, a portfolio system that runs reports but returns no holdings supplies at most the household's current value. The cash balance and the IPS (investment policy statement) target are therefore marked "not available" from it, the marker for a field that a platform answered without. The brief's "For the advisor" part, written in Step 6, then asks the advisor for both the cash figure and the target.